An agent that should never search the web, but may fetch pages from a few chosen domains, can be set up that way in Claude Managed Agents (beta) whichever of the two environment types it runs in, self-hosted among them. The configuration belongs to the agent toolset and is made tool by tool. Turning `web_search` off takes `enabled: false`. Restricting `web_fetch` by domain takes `allowed_domains`, and its counterpart for excluding domains is `blocked_domains`. Either tool accepts either kind of control.